**I'm new to this and a bit lost. The AWS Agents for DevSecOps plugin mentions an "Ops" agent. What jobs does that one take on?**

AWS Ops Agent is one of the two agents that power the AWS Agents for DevSecOps plugin for Claude Code, the other being AWS Security Agent. On the release side, AWS Ops Agent performs release readiness review of code changes and automated release testing of web and API based applications. On the operations side, it handles operational incident response and topology exploration, and it also runs telemetry queries. Security scanning, penetration testing and vulnerability remediation are the job of AWS Security Agent instead.